Plain, family and variant are the three shapes of a product or listing record in Claude Commerce Agents (Anthropic's anthropics/commerce-agents repository). A plain record has no options. A family has `options`, and its details list its variants. A variant has `option_values` (one value per option), `variant_of` (the family's id), and its own id, price and stock. Cart, price and restock writes accept plain or variant ids only; pause, promotion and content edits may name the family. A family record looks like this:

```text
{"product_id": "P-88", "title": "Trail Tee", "price": 24.0,
 "options": {"size": ["S", "M", "L"]}}
```